Eric Pace, Head of AI at Cox Communications, explained in Anthropic's June 25, 2026 Q&A how his team chose where to apply AI. President Mark Greatrex set revenue growth, experience and expense as the focus and gave the team carte blanche to find the best ways to get the benefits. Pace said most companies Cox talks to pursue efficiency AI, while Greatrex pushed for attention to top-line growth and experience too. Governance already in place let the team say no to a lot of ideas and focus only on those it believed would drive real benefit.